**Q: So I tried reading through the clinical-trial-protocol skill and saw it depends on an MCP server. If I haven't installed that, it should tell me how rather than just die, right?**

Right. The error-handling requirements of the clinical-trial-protocol skill, in the anthropics/healthcare GitHub repository, tell Claude to explain how to install the MCP server if it is unavailable. The problem is detected in Step 1, the research step, and you can retry after installing. No fallback is available, because the server is required for protocol research. For step failures in general, the skill tells Claude to give you the option to retry or exit. Progress is saved automatically in waypoints, the files in the skill's `waypoints/` directory.